The `triage` skill handles diagnosis in Anthropic's On-Call Kit. Like every skill in the kit, it is a markdown instruction file, and it tells Claude to classify the symptom, load the matching reference file, check `lessons.md` (the record of what past incidents taught) for known causes, and post a grounded diagnosis with evidence links. If the human on-call pushes back and asks whether it could be something else, the kit's incident loop has Claude check the new hypothesis against the data and report back either way.